**Per-directory `CLAUDE.md` files and path-scoped rules in Claude Code**

A per-directory `CLAUDE.md` file and a path-scoped rule under `.claude/rules/` are two Claude Code mechanisms with the same job: each aims instructions at one part of a repository's tree instead of the whole codebase. They differ in two respects. The first is location, since the `CLAUDE.md` sits inside the directory it describes and the rule sits in the central `.claude/` folder at the repository root. The second is load timing, meaning the moment at which Claude Code brings the instructions into context.